**Dialogue: one wildcard rule or an exact match for Claude API access?**

Tomás and Mei are connecting the Kubernetes namespace `inference` to the Claude API with Workload Identity Federation (WIF). They disagree about the federation rule, which decides which tokens are accepted and which Anthropic service account they map to.

**Tomás:** The namespace has three service accounts. I would write `system:serviceaccount:inference:*` once, since the trailing `*` makes `subject_prefix` a prefix match.

**Mei:** It would cover every service account in `inference`. Should all three act as the same Anthropic service account?

**Tomás:** No, only `inference-worker` calls Claude.

**Mei:** Then the wildcard is wrong here. It is meant for the case where the whole namespace maps to one Anthropic service account. Use the full subject, which is checked against the token's `sub` claim, and add the audience set on the projected token.

```json
"match": {
  "subject_prefix": "system:serviceaccount:inference:inference-worker",
  "audience": "https://api.anthropic.com"
},
"target": {
  "type": "service_account",
  "service_account_id": "svac_..."
}
```

**Tomás:** So the rule is what joins the two kinds of service account?

**Mei:** Yes. `match` describes the Kubernetes identity, `system:serviceaccount:<namespace>:<service-account>`, and `target` names the Anthropic account. The pod carries an `svac_...` ID in `ANTHROPIC_SERVICE_ACCOUNT_ID` and the rule's `fdrl_...` ID in `ANTHROPIC_FEDERATION_RULE_ID`.

**Tomás:** Where do I enter this?

**Mei:** Open the Workload identity page of the Claude Console at `platform.claude.com/keys/workload-identity`, click **Connect workload** and pick the **Kubernetes** tile. The wizard takes you through the issuer, the service account and the rule. You can also send identical values to the Admin API.